**`ccr:session_id`**

`ccr:session_id` holds the session ID, in `cse_...` form, in the token of a Claude Code session running in a self-hosted environment, a public beta on Team and Enterprise plans. It equals the suffix of the `sub` claim and is the same string as `CLAUDE_CODE_REMOTE_SESSION_ID`. Lifecycle hooks receive `CLAUDE_RUNNER_SESSION_ID`, which uses a different prefix. Replace `cse_` with `session_` to match the claim to that variable.